Yuki runs Claude Code under WSL2 through the sandbox runtime (`@anthropic-ai/sandbox-runtime`, in beta research preview). Her settings allow writes to `/tmp/claude`, and it worked yesterday, but after restarting the machine that grant seems to have no effect.

On Linux and WSL2, the runtime honors a write grant only when the path already exists, and a restart can wipe `/tmp`. The solution is to create `~/.claude`, `~/.claude.json`, and the runtime-files directory ahead of time, both before the first launch of Claude Code and again after every restart:

```bash
mkdir -p ~/.claude "${CLAUDE_CODE_TMPDIR:-/tmp/claude}" && { [ -f ~/.claude.json ] || echo '{}' > ~/.claude.json; }
```

The command uses `CLAUDE_CODE_TMPDIR` when that variable is set and `/tmp/claude` otherwise, and it writes `{}` to `~/.claude.json` only if the file is missing.